"API key not set" is one of the problems listed in the troubleshooting part of the Autonomous Coding Agent Demo's README, in Anthropic's claude-quickstarts repository. The fix is to make sure the environment variable `ANTHROPIC_API_KEY`, which holds the Anthropic API key, is exported in the shell environment. The demo's prerequisites show the command for doing so:

```bash
export ANTHROPIC_API_KEY='your-api-key-here'
```